A Claude Code command shaped like `/plugin-name:skill-name`, where the part before the colon names a plugin, runs a skill that the plugin supplies. The skill's `SKILL.md` instruction file is found at `<plugin>/skills/<skill-name>/SKILL.md`, and its availability follows the plugin: any place the plugin is enabled has the skill. Distributing instructions this way is one route to reaching a whole team, and the result is called a plugin skill.